**Ghost text for mid-prompt commands in Claude Code**

Ghost text is how Claude Code previews a command name outside fullscreen rendering when you type `/` after a space, plus some letters, partway through a prompt. The rest of the top match appears at your cursor, along with a count such as `+2` when more commands match. `Tab` inserts the match when there is only one. When several match, `Tab` opens the list, and you choose a row with the arrow keys and `Enter`.